A scheduled export of Claude Code metrics fails unnoticed for a week. Are those days lost? They can be requested again, one date at a time, because past analytics are retained and there is no specified deletion period for them. The place to fetch the missed days is the Claude Code Analytics API, the Admin API endpoint that tracks Claude Code usage on the Claude API.